# Worked example: reading an MCP tunnel's token from an existing integration

An operations script written against the Claude Admin API needs the connection token of one MCP tunnel. The script uses Reveal Tunnel Token, a beta endpoint that is now deprecated. Existing integrations like this one keep working with the `anthropic-beta: mcp-tunnels-2026-05-19` header and the `org:manage_tunnels` scope, but only during the migration window that precedes the endpoint's removal.

**Step 1: gather the inputs.** The endpoint has a single path parameter, `tunnel_id`, a string holding the ID of the Tunnel. The script keeps it in `$TUNNEL_ID`. Two headers are defined for the request: `anthropic-version`, which is optional, and `anthropic-beta`.

**Step 2: send an empty POST.** The request has no body, and the curl command declares a length of zero.

```bash
curl https://api.anthropic.com/v1/organizations/tunnels/$TUNNEL_ID/reveal_token \
    -X POST \
    -H 'Content-Length: 0' \
    -H 'anthropic-version: 2026-10-21' \
    -H 'anthropic-beta: mcp-tunnels-2026-05-19' \
    -H "Authorization: Bearer $ANTHROPIC_API_KEY"
```

**Step 3: read the response.** A 200 response contains a `BetaOrganizationTunnelToken` object.

```json
{
  "id": "ttkn_bb97000eaec162831399ca9b6684a4fdf5be49ace5683057b017aab5c87e19e0",
  "tunnel_token": "eyJhIjoiRVhBTVBMRSIsInQiOiJFWEFNUExFIiwicyI6IkVYQU1QTEUifQ==",
  "type": "tunnel_token"
}
```

The object has three fields. The string in `tunnel_token` is the connection token that the script came for. The string in `id` identifies the current token value. The `type` field names the object type and is always `tunnel_token`. Because `tunnel_token` appears both as a field name and as the value of `type`, the script should take care to read the field called `tunnel_token` when it extracts the credential.